**Q: I've heard two stories about zero data retention with Claude API user profiles: that we vet customers, and that customers apply to Anthropic. Which is true?**

Both routes exist. If you offer zero data retention (ZDR) to your end customers, the customers who use Claude through your product or platform, eligibility is handled in one of two ways. In the first, you check which end customers are eligible. In the second, your end customers apply to Anthropic for ZDR, and you don't check them yourself. The second route applies if Anthropic told you that your end customers apply to Anthropic. These ZDR requirements concern promptable offerings on certain models.